**Q: Just checking my reading of the clinical-trial-protocol skill's template: it's on the site investigator to know what the IRB requires for deviations, right?**

That reading is correct. The example text in `FDA-Clinical-Protocol-Template.md`, from the clinical-trial-protocol skill in Anthropic's anthropics/healthcare repository, makes the site investigator responsible for knowing and adhering to the requirements of the reviewing Institutional Review Board (IRB). It also says protocol deviations must be sent to the reviewing IRB according to that IRB's policies. Further details about handling protocol deviations are left to the study's Manual of Procedures (MOP). The wording is offered as a guide and may be customized for a particular trial.